An administrator at a media company gets a ticket from an editor-turned-developer who can't start a remote session on a Linux server. The screenshot from Claude Desktop shows `Your organization's launcher isn't set up on <host>`, with the server's name filled in, and the administrator wonders how this relates to model credentials.

Claude Code on an SSH host needs an inference credential that works there. When the credential kind is refused, Claude Desktop ordinarily shows "SSH sessions can't use your model provider settings". The title changes under two conditions together: `claudeCodeProcessWrapperEnabled` is on, and a Linux or macOS host names no launcher, the program that would start Claude Code there. The administrator can therefore read three things from this card: the setting is on, the credential kind was refused, and this host names no launcher.